The `/feature-dev` command of the Feature Development Plugin (anthropics/claude-plugins-official) requires each code-explorer agent, one of the agents it launches in Phase 2 to trace existing code, to include a list of 5-10 key files to read. When the agents return, Claude is told to read all the files they identified in order to build deep understanding. It then presents a comprehensive summary of the findings and patterns discovered.